Work too large for a single context window can be divided among subagents, as many as 25 at once, running on a Claude model one tier below the model that directs them. In Anthropic's tests on such work, quality held and spending was roughly a third below that of the directing model working solo at default effort. Routine work needs its own measurement first. This design is called the orchestrator strategy.